Buried in a Ruby app for a community theater's box office is a helper that glues strings together to form the address for Claude requests. The developer wrote it after seeing the host `claude.googleapis.com` and learning that the URL differs from the Claude API's.

The app runs on Claude Models on Google Cloud (Anthropic managed), which Anthropic operates and which is reached through a Google Cloud project. The helper should be deleted. SDK code for this platform never spells out the endpoint, because the client assembles it from three values: project ID, workspace ID and location. The developer sets the first two and leaves the location at its default, `global`:

```bash
export ANTHROPIC_GOOGLE_CLOUD_PROJECT="box-office"
export ANTHROPIC_GOOGLE_CLOUD_WORKSPACE_ID="wrkspc_..."
```

The beta Ruby client then needs no address:

```ruby
client = Anthropic::GoogleCloudClient.new
```